`.claude/agents/verifier.md` is the example Claude Code subagent definition in Anthropic's AI-native SDLC playbook. Its frontmatter sets the name to `verifier`, describes when it runs, and limits it to the `Bash` and `Read` tools. The body has it start the app, try the changed behavior along with the two closest flows, and report without making fixes.

```
---
name: verifier
description: Runs the app and checks the change works before the session
  reports done
tools: Bash, Read
---
Start the app with make run. Exercise the changed behavior and the two
nearest neighboring flows. Report what you ran, what you saw, and any
behavior that does not match plan.md. Do not fix anything; report only.
```